A server from a project's `.mcp.json` file can be both approved and rejected in Claude Code's settings, and in that conflict the rejection holds. Naming the MCP server in `enabledMcpjsonServers` doesn't bring it back, and neither does setting `enableAllProjectMcpServers` to `true`. If an approved server is still being skipped, check whether its name is in `disabledMcpjsonServers`, which takes precedence. Here `github` remains rejected:

```json
{
  "enabledMcpjsonServers": ["memory", "github"],
  "disabledMcpjsonServers": ["github"]
}
```